**Q: I don't have my old exams on this laptop. What happens when the law-student setup interview asks for uploads, and will it rush ahead while I go looking?**

It is designed to wait. The `cold-start-interview` skill of Anthropic's claude-for-legal `law-student` plugin tells Claude to pause for real answers. When a question needs more than a quick tap, Claude is to say "This one needs a typed answer — I'll wait" and hold the next question until you respond.

For uploads, meaning syllabi, outlines, graded essays, old exams and MBE sets, you have three choices: paste the contents, share a file path, or say "skip for now." If you skip, the gap is flagged in your practice profile, the configuration the interview writes, so you can fill it later.